A sales engineer at an industrial sensor firm demonstrated a prototype to one customer, who had signed a confidentiality agreement first. He now worries that the meeting ruined the firm's chance of a patent.

In-house counsel checks with `/ip-legal:invention-intake`, a skill in the ip-legal plugin of Anthropic's claude-for-legal repository. Its bar-date screen says that four kinds of activity are usually not "public" for § 102 purposes: confidential customer demonstrations under NDA (a non-disclosure agreement), internal use, beta releases to named parties under NDA, and draft papers not yet submitted. The skill adds that this depends on the facts. So the demo is probably not fatal, but it is not waved through either. Whenever the disclosure was to a customer or external party, even under NDA, the skill flags the specifics for the prosecution team to assess.